A `400` response to a project-level chargeback query in Claude's beta Usage and Cost Analytics API can come from the organization's type or access. Only Claude Enterprise organizations with access to project tags may group or filter this way, so a Claude Console organization gets the error. Including chat and session tags is subject to the same project tag rules, and keys of a parent organization have rules of their own. The affected dimensions are project tags and `claude_project_id`.